**Claude called two tools at once. What gets appended to the history?** *My manual Go loop handles single calls. With two results, is it one message each?*

One user message holds both. The Anthropic Go SDK has three helpers for this step. `resp.ToParam()` converts the `Message` response into a `MessageParam`; append it before processing the calls. `anthropic.NewToolResultBlock(id, content, isError)` builds a `tool_result` block for each call, where the ID is the `tool_use` block's `ID`. `anthropic.NewUserMessage(blocks...)` is variadic and wraps all the results as a single user turn.

```go
messages = append(messages, resp.ToParam())

// for each tool call, with result as your tool's output string:
toolResults = append(toolResults,
    anthropic.NewToolResultBlock(block.ID, result, false))

// after all calls:
messages = append(messages, anthropic.NewUserMessage(toolResults...))
```